February 12, 2027 is the date before which a verifier of the beta Access Transparency log does not demand an ML-DSA-65 signature. Keys with algorithms the verifier lacks are also excused. On a planned rotation's switch date, the verifier asks for whichever ECDSA key, old or new, the checkpoint names. Apart from those exceptions, a checkpoint just fetched from the Compliance API must carry a valid signature from all keys that Anthropic's Published key fingerprints table shows as signing on the day of the fetch. These are the required keys.